**Finding vulnerabilities without running your own sandbox**

*Q: We're a three-person team and nobody has time for infrastructure. I assumed that using Claude to look for security bugs means writing an Agent SDK pipeline, isolating it ourselves, and figuring out how to run it at scale. Is that the only way?*

A: No, building on the Claude Agent SDK is only one option. If sandboxing and scaling are the parts you want to avoid, look at Claude Code Security. As the Claude Cookbook's vulnerability detection agent tutorial of April 22, 2026 describes it, you point Claude Code Security at a repository, and Anthropic takes care of both the sandboxing and the scaling. It's a managed product with the same find-and-triage capability as the tutorial's self-built agent: it hunts for vulnerabilities, then vets the findings.